# Briefing in questions: Claude apps gateway on AWS

**What does the anthropics/claude-code repository provide for AWS?**
Its `examples/gateway/aws` directory contains reference artifacts for deploying Claude apps gateway on AWS, using Amazon Bedrock as the gateway's upstream.

**Is it supported for production?**
No. The files are described as "a working example rather than a supported production deployment," and users are told to adapt them to their own environment.

**Where does the gateway run?**
The reference deployment names two options. One is ECS on Fargate, where ECS stands for Elastic Container Service. The other is EKS, the Elastic Kubernetes Service.

**Which other AWS services are involved?**
Amazon RDS for PostgreSQL and AWS Secrets Manager are both part of the reference deployment.

**How does the gateway authenticate to Bedrock?**
It uses IAM-role auth, which means access through an AWS Identity and Access Management role.

**Is there written guidance?**
A walkthrough is published at https://code.claude.com/docs/en/claude-apps-gateway-on-aws.

**Are there other examples to consult?**
AWS maintains related Claude apps gateway samples that cover various customer environments. These are kept outside anthropics/claude-code, in the aws-samples/anthropic-on-aws repository on GitHub, under the `claude-apps-gateway` folder: https://github.com/aws-samples/anthropic-on-aws/tree/main/claude-apps-gateway.